The spare computer in a bakery chain's back office looks like a convenient place to execute an ordering agent's commands. It also holds supplier price lists, saved logins and a copy of the API key for the chain's self-hosted Claude Managed Agents server.

That machine is the wrong home for a worker, the process that runs the agent's tools. The output of `cma-server-admin bootstrap`, which creates a worker's environment and key, carries this warning:

```text
# the agent gets an unrestricted shell that runs as you and can reach anything you can
```

Two rules apply to workers that you run yourself. Run them in a container or VM that holds nothing you need to protect, and keep the server API key off the machines that run them. The developer creates an empty VM for the worker and doesn't copy the server API key onto it.